**Q: My understanding is that Anthropic's Research Desk workshop is really about orchestrating long-running agents, with the finance part as the example, and that the work doesn't stop when I close my laptop. Correct?**

Yes, that matches how the workshop describes itself. The README for the Research Desk (in anthropics/cwc-workshops) states that the point of the exercise is "the fan-out/fan-in shape of long-running agent systems": many sessions feeding one durable body of knowledge. A long-lived server orchestrates those sessions and holds the credential.

Fan-out here means starting one filing analyst session per ticker, and fan-in means collecting their results. The app's own server fulfils the custom tool that dispatches the analysts, and for that reason the README says the fan-out "keeps running with your laptop lid closed."